**Why no error reached the redirect URI**

An app built on the Claude Platform OAuth beta can't count on every failure arriving at its callback. In one case `auth.claude.com` displays its own error page and performs no redirect, so your handler gets no `error` parameter to read. Recovery means beginning again with a new pushed authorization request (PAR) from your back end. This happens when the authorization request carries a `request_uri` that was already used or has passed its expiry.